Only 1,762 births were attended by medical personnel between January and May 2026 in areas where more than 6,000 pregnant women had prenatal checkups at facilities supported by the International Rescue Committee (IRC). Field investigators found that women in conflict-affected areas cope in ways that include going to relatives in safer places and turning to trained community midwives when health centers close. This previously invisible gap came to light through the IRC's dashboard built with Claude.